How little code does an addition tool for Claude need in Python? A typed signature, a docstring, and one return statement are enough:

```python
from anthropic import beta_tool


@beta_tool
def calculate_sum(a: int, b: int) -> str:
    """Add two numbers together.

    Args:
        a: First number
        b: Second number
    """
    return str(a + b)
```

The return type is `str`, so the numeric result is converted before it leaves the function. No schema appears anywhere, since the arguments and docstring are read to generate one. The piece doing that reading is `@beta_tool`, the Anthropic Python SDK decorator for tools executed by the beta tool runner.